**I just installed the Anthropic package for C# and I'm staring at an empty file. What goes at the top, and how do I get a client object?**

A basic program with the Anthropic SDK for C# (the `Anthropic` NuGet package, version 10 or later) starts with three namespaces, `System`, `Anthropic` and `Anthropic.Models.Messages`, and then creates an `AnthropicClient` without passing anything to its constructor:

```csharp
using System;
using Anthropic;
using Anthropic.Models.Messages;

AnthropicClient client = new();
```

The `client` object is what you use to reach the Claude API. From there, you build a `MessageCreateParams` object describing the request, send it with `await client.Messages.Create(parameters)`, and print the result with `Console.WriteLine(message)`.